**Who executes a custom tool in Claude Managed Agents?**

The client does. A custom tool is one declared on the agent with `"type": "custom"`, and when the agent calls it and the call is allowed, the developer's own code performs the work and reports back. In the Managed Agents beta (`anthropic-beta: managed-agents-2026-04-01`), the report is an object placed in the `events` array of `POST /v1/sessions/$SESSION_ID/events`:

```json
{"type": "user.custom_tool_result", "custom_tool_use_id": "sevt_abc123", "content": [{"type": "text", "text": "No linting errors found."}]}
```

Here the output is a single text block, and the event type that delivers it to the session is `user.custom_tool_result`.